The message `No installed plugin has the id "<plugin>".` with exit code `1` tells you that Claude Code found no loaded plugin matching the id you supplied. Run `claude plugin list`, copy the complete id in the form `name@marketplace`, and try again. The command behind this error, `claude plugin configure` (v2.1.285 or later), refuses bare plugin names and needs the qualified form.